**Handoff note to the engineer taking over the billing integration**

Here is where things stand with the agent's vault credential. We run on Claude Managed Agents (beta), and the vendor secret is an `environment_variable` credential: the sandbox holds a placeholder, and the real value is substituted at egress.

The vendor's logs showed our placeholder string arriving in their token request. That symptom has two possible causes. One is a destination host that the credential's `networking.allowed_hosts` doesn't cover. The other is a request location that `injection_location` disables, in which case the placeholder is neither replaced nor stripped. The host was listed, so it was the location. I had created the credential in the Claude Console, which enables headers only unless you turn on body injection in the form. Their client posts the secret in a form-encoded body, so the vendor rejected the placeholder with its own authentication error.

Updating the credential with `{"injection_location": {"body": true}}` would enable body substitution. I held off because this request is an OAuth client-credentials grant. Substitution applies to outbound traffic only, so the session token the vendor returns would land in the sandbox unredacted. The better route is for our backend to perform the exchange and put the resulting token in the vault.

That change affects naming. The current credential's `secret_name` is `BILLING_CLIENT_SECRET`, and the token should live under `BILLING_TOKEN`. Credential keys are immutable, so you can't rename it: archive the existing credential and create a new one. The same rule covers `mcp_server_url` if we ever repoint an MCP credential at a different server.